Anthropic's support mailbox, support@anthropic.com, is the contact for further questions about Claude API pricing. It differs from the sales address, sales@anthropic.com, which is used to discuss enterprise pricing options such as volume discounts, custom rate limits and custom terms. A general pricing question that needs no custom arrangement fits the support address.